The initiating-coverage skill's quality checklist, in the equity-research plugin of Anthropic's anthropics/financial-services repository, asks for a dense layout in the DOCX initiation report: 60-80% page coverage with minimal white space. Every page carries both text and visuals, meaning charts or tables. Fonts stay consistent throughout (Calibri, Arial or similar), headers and footers include page numbers, and a professional business report template is used.